How far back an organization's programmatic audit history reaches on the Claude Platform depends on when logging was switched on. Anything that happened earlier is unavailable, because recording starts only once the Anthropic account team has been contacted and the feature has been enabled for that organization. Anthropic attached this warning about historical activities to its March 30, 2026 announcement of the Compliance API.